# Matchers in Claude Code hooks

A hook in Claude Code is a user-defined shell command that runs at a specific point in the session lifecycle, called an event. Left without a matcher, a hook runs every time its event occurs. The `matcher` field narrows that set. A formatter attached to `PostToolUse`, for example, is useful after file edits but not after every tool call Claude makes, so it gets a matcher that names the editing tools:

```json
{
  "hooks": {
    "PostToolUse": [
      {
        "matcher": "Edit|Write",
        "hooks": [
          { "type": "command", "command": "prettier --write ..." }
        ]
      }
    ]
  }
}
```

With `"Edit|Write"`, the command runs only when Claude uses the `Edit` tool or the `Write` tool. Calls to `Bash`, `Read` and all other tools do not trigger it. The pipe separates alternatives, and a comma does the same job, so `"Edit, Write"` selects the same two tools.

What a matcher is compared against depends on the event. Five events compare it with the tool name: `PreToolUse`, `PostToolUse`, `PostToolUseFailure`, `PermissionRequest` and `PermissionDenied`. Typical values for them are `Bash`, `Edit|Write` and the regular expression `mcp__.*`. `PreSkillShellCommand` is a close relative: its matcher filters on the tool that runs the command, such as `Bash` or `PowerShell`.

Ten events cannot be filtered by a matcher at all. `UserPromptSubmit`, `PostToolBatch`, `Stop`, `TeammateIdle`, `TaskCreated`, `TaskCompleted`, `WorktreeCreate`, `WorktreeRemove`, `CwdChanged` and `MessageDisplay` have no matcher support, and hooks on them fire on every occurrence.